# Tool runners that resume a turn run its earlier tool calls

A tool runner from `thread.NewToolRunner` that resumes an early-stopped turn on an Anthropic Go SDK message thread (beta) also executes the turn's earlier tool calls. Those calls do not appear in the message it returns, and they include calls at which a previous runner was stopped with `break`. For control over which calls run, finish the turn with `Send` and answer its calls in `thread.Messages()` yourself.